**Two catch-all steps when Claude's phone actions misbehave on Android**

If drafting a text, creating an event, setting an alarm or another device action isn't working and more help is needed, there are two broad remedies that aren't tied to any single feature. One is getting the newest version of the app from the Google Play Store. The other is simply restarting it. Both are the general troubleshooting advice for the Android app integrations in Claude for Android.